**Claude's narration before a tool call never shows up in my UI. Am I parsing the response wrong?**

*I render every `text` block from the Messages API, but the sentence I expect before a tool call is missing. There's just an empty `thinking` block.*

Your parser is probably fine. On some Claude models, whatever Claude writes ahead of a tool call can be returned as a `thinking` block rather than a `text` block. With `thinking.display` at its default on those models, the block arrives empty, so your application has nothing to render. The `wait` tool used with async tools (which Claude calls when it has nothing else to do or say until a slow result arrives) counts as a tool call here, so text written just before `wait` can vanish the same way.